A backup of Claude Desktop on third-party (3P) data can pick up conversation text or a credential through crash dumps, which the app may write unencrypted after a crash. To avoid that, exclude four folders in the app's application-data directory from the backup. Three of them are where dumps can land: `Crashpad/`, `Crashpad-local/`, and `Crashpad-log/`. The fourth is `sentry/queue/`, the location of unsent crash reports.